Subtitle files for a documentary series pass through several hands in one studio's tool: one AI agent extracts the dialogue, another fixes timing, and a third tidies line breaks. The developer runs each as a separate job and wrote glue code that downloads every intermediate file from one job and uploads it to the next.

Claude Managed Agents (beta) offers multiagent sessions for this arrangement. One agent, called the coordinator, can delegate work to other agents inside a single session. Every agent in that session shares the same container and filesystem, so a file written by the timing agent is already on disk where the line-break agent can open it. The download-and-upload glue becomes unnecessary.

Sharing stops at the container. Each agent runs in its own thread with a separate conversation history, so the files are common to all agents while their contexts are not.